A server can accept an MCP App's requests from Claude on desktop and web while refusing the same app's requests from iOS. This happens when the server insists on seeing a `Referer`, because cross-origin subresource requests from iOS arrive without one, whether they come from Safari or from the Claude iOS app. The omission is part of tracking prevention in WebKit on iOS, and WebKit bugs 206521 and 179053 cover it.